**What a parser of the legacy cost report must read**

Code that parses the legacy Claude API cost report needs three things from a 200 response: the list of time buckets, a true-or-false signal that further results remain, and a cursor for requesting them. These arrive as `data`, `has_more` and `next_page`, the only fields at the top level of the JSON object. The two pagination fields look like this:

```json
"has_more": true,
"next_page": "page_MjAyNS0wNS0xNFQwMDowMDowMFo="
```

This shape belongs to Get Cost Report (`GET /v1/organizations/cost_report`). A new integration should be built on `GET /v1/organizations/analytics/cost` rather than on this legacy endpoint.